A release engineer named Sasha schedules a nightly job that refreshes the team's Claude Code plugins on a build machine. One plugin comes from a command source, meaning its marketplace declares a command that installs it. The marketplace recently changed that command. At her desk Sasha would be prompted to accept the change, but nobody is there to answer a prompt in a scheduled job.

The `-y, --yes` flag on `claude plugin update` accepts a changed install command from a command-source plugin without the prompt:

```bash
claude plugin update builder@my-marketplace -y
```

The flag is required when stdin or stdout isn't a TTY (an interactive terminal), unless `--accept-command` is passed instead. That alternative, available in Claude Code v2.1.271 or later, accepts one specific command by the `sha256` an earlier `--json` run reported, and it can't be combined with `-y`.